**Q: I'm well under 200 skills, yet my save fails with "The configuration as a whole: Must be at most 256 KiB as JSON." I wasn't even editing skills. What's going on?**

You've hit a size limit that's separate from the 200-skill cap. The Enterprise Admin Console stores at most 256 KiB for your whole configuration, and that total includes Claude Desktop settings and permission policies along with your Claude for Microsoft 365 settings. Long skill URLs and descriptions can use up the space before you list 200 skills. Any save that goes over the limit fails with that message, whichever setting you changed. To save, shorten skill URLs or descriptions, or remove skills.